Which workspace the API key belongs to decides how the link to a Claude Managed Agents session trace is written. A key outside the Default workspace requires the workspace ID after `/workspaces/`, while a key inside it uses the word `default`. The session ID closes the path, giving `https://platform.claude.com/workspaces/default/agents/sessions/{session_id}` in the Default case. This PHP snippet keeps the workspace segment in a variable, with `$session` returned by `$client->beta->sessions->create()`.

```php
$workspace = 'default'; // replace with the workspace ID if the key is not in Default
echo "https://platform.claude.com/workspaces/{$workspace}/agents/sessions/{$session->id}\n";
```